**Testing the prefix check by editing `system`**

A prefix check failure is easy to cause deliberately: the Claude API compares `system` with what preceded each thinking block, so changing or adding it invalidates the block. On Claude Fable 5.1, Claude Opus 5.5, Claude Sonnet 5.5, and Claude Haiku 5.5, this reveals whether a request gets a 400 error or no error.

1. Pick a conversation holding a thinking block from one of those models, and change or add `system`.
2. Send it to the same model with the beta header `thinking-binding-controls-2026-08-01`, leaving `prefix_mismatch_behavior` unset.

The result covers that request alone and guarantees nothing afterward, so handle both cases in code.